# How to fetch pending spend limit increase requests with curl

This procedure uses the Claude API's List Spend Limit Increase Requests endpoint, one of the beta organization endpoints.

**1. Start with the unfiltered call.** The documented example sends the API key as a bearer token and sets `anthropic-version`, which is an optional string header on this endpoint.

```bash
curl https://api.anthropic.com/v1/organizations/spend_limit_increase_requests \
    -H 'anthropic-version: 2026-10-21' \
    -H "Authorization: Bearer $ANTHROPIC_API_KEY"
```

**2. Narrow by status.** The optional `status[]` query parameter takes an array of `BetaSpendLimitIncreaseRequestStatus` values. Three exist: `"approved"`, `"denied"` and `"pending"`. Leaving the parameter off returns requests of every status.

**3. Narrow by requester.** The optional `actor_ids[]` parameter takes an array of strings. Each string is a tagged user ID, which begins with `user_`.

**4. Set the page size.** The optional `limit` parameter is a number from 1 to 1000, and it is 20 when you don't send it.

The following call combines all three parameters to ask for up to 100 pending requests from a single requester:

```bash
curl -G https://api.anthropic.com/v1/organizations/spend_limit_increase_requests \
    --data-urlencode 'status[]=pending' \
    --data-urlencode 'actor_ids[]=user_01WxYzAbCdEfGhJkMnPqRsTu' \
    --data-urlencode 'limit=100' \
    -H 'anthropic-version: 2026-10-21' \
    -H "Authorization: Bearer $ANTHROPIC_API_KEY"
```

The square brackets belong to the names `status[]` and `actor_ids[]`, while `limit` has none. Because each parameter is optional, you can drop any of the three lines, for example removing the `actor_ids[]` line to see pending requests from all requesters.